**Telling an email action which message to change**

Starring or labeling a message from a listener script in the email-agent demo (`anthropics/claude-agent-sdk-demos`) requires an identifier string, not the whole `Email` object. The TypeScript methods on `ListenerContext`, for example `starEmail(emailId: string)`, take that string first. In an `email_labeled` handler the email is nested inside `data`, so the path is one level deeper. Either way, the value the examples supply is the email's `messageId`.

```typescript
// email_received handler
await context.starEmail(email.messageId);

// email_labeled handler
await context.starEmail(data.email.messageId);
```